**Q: A coworker keeps saying "just /ship it." What does that actually do in Claude Code?**

`/ship` is a Claude Code command that takes a change toward a mergeable pull request. If your branch doesn't have a pull request yet, the command opens one. Claude then reviews the change and works on feedback and failing checks, with the aim of getting the pull request ready to merge.

Typing `/ship` therefore covers three jobs that you might otherwise request separately: opening the pull request, reviewing it, and following up on what reviewers and checks report. The merge itself stays with you once the pull request is ready.